**Getting a 400 on `claude-sonnet-5-6` with thinking type `"between_tools"`. Tried `"disabled"`, same result. Will lower effort let it through?**

No effort level will. Claude Sonnet 5.6 returns a 400 error for a thinking type of `"disabled"` or `"between_tools"` at every effort level, because adaptive thinking is always on for this model.

If your code ran with thinking off on an earlier model, leave the `thinking` field out entirely (`Thinking` in the C# and Go SDKs) and start with `low` effort, set through `output_config.effort`. In Python:

```python
client = anthropic.Anthropic()

response = client.messages.create(
    model="claude-sonnet-5-6",
    max_tokens=4096,
    messages=[{"role": "user", "content": "Rewrite this sentence more plainly: We will leverage synergies."}],
    output_config={"effort": "low"},
)
```

At `low`, Claude Sonnet 5.6 uses fewer tokens but checks its work less.